Hana inherited a reporting service that calls Claude through Google Cloud, and requests keep going out under an identity she did not expect. She is logged in with `gcloud` on her laptop, yet the code also passes a service-account object and a token function to the client.

`AnthropicGoogleCloud` in the Anthropic Python SDK chooses credentials in a fixed order, and the first match wins unless `skip_auth=True` is set:

1. `token_provider`, a callable that returns a GCP access token.
2. `credentials`, a `google.auth` Credentials object, refreshed as needed.
3. Application Default Credentials, discovered through `google.auth.default()`.

In Hana's service the token function is the first match, so it takes priority over both the service account and her own login. Removing `token_provider` makes the client use the `credentials` object, and removing both arguments leaves Application Default Credentials in charge.